Suppose a trend line for chat or Cowork drops midway through a month while overall active users, total cost, and total token usage hold steady. In the Claude Enterprise Analytics API, that pattern fits usage being reported in a new place. Earlier days keep their chat or Cowork attribution, and usage shifts to a separate set of figures once a user begins working in Chat and Cowork unified, the version of claude.ai chat that includes Cowork's features.